The CSM account-health watcher is a proactive agent that OpusClip's B2B revenue team was actively building toward, as reported in Anthropic's Claude Code case study of the AI video clipping company. CSM stands for customer success manager. As planned, the watcher continuously monitors three kinds of data: usage, support, and CRM (customer relationship management) data. It then surfaces churn risk or expansion opportunity before either side has asked.